**Partial cache reads on a turn with no marker**

You may see a turn of a Claude API message thread (beta) read some history from the prompt cache although you marked nothing on it. That can happen, but it doesn't show that new turns are being cached. A marker on the closing block of `messages` writes the cache on its own request, so each turn that should be cached needs one. The marker is a `cache_control` breakpoint. Threads use the `message-threads-2026-08-12` header.